Receiving a Claude reply as a sequence of Server-Sent Events (SSE) works alike on both clients of the Anthropic Python SDK. Synchronous code on `Anthropic` iterates with `for event in stream`, while async code on `AsyncAnthropic` awaits the request and uses `async for`. Either way, the switch is `stream=True` on `messages.create`.

```python
import asyncio
from anthropic import AsyncAnthropic

client = AsyncAnthropic()


async def main() -> None:
    stream = await client.messages.create(
        max_tokens=1024,
        messages=[{"role": "user", "content": "Hello, Claude"}],
        model="claude-opus-5-6",
        stream=True,
    )
    async for event in stream:
        print(event.type)


asyncio.run(main())
```